**Lost unpushed work after a runner exits during a proxy outage**

Unpushed work disappears when a Claude Code session is interrupted and resumes on a different self-hosted runner. One way this happens begins with a runner whose API calls are failing, which is removed after its lease runs out and then exits. The cause in that chain is a self-hosted Agent Proxy that stayed down longer than the lease of a runner registered through it. During the same downtime, runners that register through the proxy are also unable to start.